**My worktree-isolated Claude Code session only shows "Error editing file" with no reason. Where's the actual explanation?**

Press `Ctrl+O` to open the transcript view. When the worktree-isolation guard, which stops writes from reaching the shared checkout, blocks a file edit because it can't safely resolve the path, the conversation view shows just the short `Error editing file` line. The full message appears in the transcript view. Blocked commands are displayed differently: the message is printed in the command's output, reports the same cause for the working directory, and ends with `re-run the command from its direct symlink-free path`. In both cases Claude receives the complete message as a tool error and usually retries without your help.